Lucía's weather widget blends neatly into Claude on the web, but a colleague opened it in a different host application and sent a screenshot of it boxed inside an outlined card that her CSS never defined.

That card comes from the host, and an MCP App can ask not to have it. Setting `prefersBorder: false` in the UI resource's `_meta.ui` object stops the host from wrapping the widget in its own bordered card. Claude web's default is already borderless, which is why Lucía never saw the outline, but other hosts differ. Stating the preference explicitly keeps the app portable. In the TypeScript content entry returned from `registerAppResource`, she adds:

```ts
_meta: {
  ui: {
    prefersBorder: false,
  },
},
```